Anthropic's standard BAA (business associate agreement) is what an organization admin reviews and executes to enable HIPAA readiness for the Claude API. Eligible organizations do this directly in the Claude Console, on the Data privacy page at `platform.claude.com/data-controls/privacy`. Anyone who can't open that page or find the option asks an organization admin to enable it. An organization that requires a negotiated BAA contacts the Anthropic sales team.